**`retrying` and `exhausted`**

`retrying` and `exhausted` are values of `retry_status.type` on a `session.error` in Claude Managed Agents (beta). Such an error can appear on the stream of a workflow run's thread when a model request is rate limited (`model_rate_limited_error`) or the model is overloaded (`model_overloaded_error`). With `retrying`, the server is repeating the request and the thread remains at work. With `exhausted`, the thread has failed.